A `503` from the Claude API unlink endpoint, `POST /v1/user_profiles/{id}/unlink`, signals a possibly partial result: only some of the Linked billing customer's connections may have ended. Recover by sending `auth.claude.com` one revocation request for each `connection_id` that you had stored before the failed call. There is no time limit on this fix. It ends whatever remains and leaves alone any connection that the customer made since. The endpoint is part of the Claude Platform OAuth beta.